Choosing between regex and BM25 for tool search on the Claude API is a choice of algorithm, not an upgrade path: both came out together and neither replaces the other. The dated `type` strings share one suffix, giving `tool_search_tool_bm25_20251119` and `tool_search_tool_regex_20251119`. Leaving the date off is also accepted. In that case `tool_search_tool_bm25` or `tool_search_tool_regex` acts as an alias that resolves to whichever dated version is latest.